**Q: I logged in with `ant` and picked a workspace, yet my script doesn't seem to use that login. What could override it?**

Check whether `ANTHROPIC_API_KEY` is set. After you sign in with Anthropic's `ant` CLI, the Claude SDK and the CLI use those credentials automatically, unless that environment variable is set.

The sign-in itself, recommended for local development with the Claude Managed Agents beta, is one command:

```bash
ant auth login
```

It opens your browser. The first time, you select an organization if you belong to more than one, and then a workspace. One more thing to check on Windows: if you signed in inside Windows Subsystem for Linux (WSL), your code must run there too.